Requests under `/v1/organizations/workspaces` on Claude Platform on AWS are authorized by AWS IAM, with one action per route. Posting to the collection path requires `CreateWorkspace`, and reading it with `GET` requires `ListWorkspaces`. At `/v1/organizations/workspaces/{id}`, a `GET` needs `GetWorkspace` and a `POST` needs `UpdateWorkspace`. Archiving goes through `POST /v1/organizations/workspaces/{id}/archive`, which is permitted by `ArchiveWorkspace`. In a policy, each name takes the service prefix, for example `aws-external-anthropic:ArchiveWorkspace`.